Lena, a backend developer at a furniture retailer, needs the complete access list of a large Claude project. She has been trying to decode the token in each response so that her code can compute where the next batch starts.

The Claude Compliance API's List project collaborators endpoint makes that unnecessary and unsafe. Each response includes `has_more`, a boolean saying whether more records exist beyond the current results, and `next_page`, a string or null. To continue, she sends the `next_page` value unchanged as the `page` query parameter, here stored in `$NEXT_PAGE`:

```bash
curl -G https://api.anthropic.com/v1/compliance/apps/projects/$PROJECT_ID/collaborators \
    --data-urlencode "page=$NEXT_PAGE" \
    -H 'anthropic-version: 2026-10-21' \
    -H "Authorization: Bearer $ANTHROPIC_COMPLIANCE_API_KEY"
```

She repeats this while `has_more` is true. The token is opaque: clients should not parse or interpret it, because its format may change without notice. Her decoding code should be removed.